**I've inherited a Claude Code setup with several cache knobs: `promptCacheTtl`, `ENABLE_PROMPT_CACHING_1H`, `FORCE_PROMPT_CACHING_5M`. I assumed `CLAUDE_CODE_PROMPT_CACHE_TTL` beats all of them. Right?**

It beats two of the three. `CLAUDE_CODE_PROMPT_CACHE_TTL`, which picks the main conversation's prompt cache TTL (time to live) as `5m` or `1h`, takes precedence over the `promptCacheTtl` setting and over `ENABLE_PROMPT_CACHING_1H`. The exception is `FORCE_PROMPT_CACHING_5M`, which overrides `CLAUDE_CODE_PROMPT_CACHE_TTL`. So if you set `CLAUDE_CODE_PROMPT_CACHE_TTL` to `1h` and it seems to have no effect, look for `FORCE_PROMPT_CACHING_5M` in your shell and in the `env` block of your settings files. Confirm as well that you run Claude Code v2.1.242 or later, which the variable requires. The API charges a higher rate for 1-hour cache writes.